**Size limit on messages between Claude Code sessions**

A message that Claude sends from one of your Claude Code sessions to another on the same machine can be at most 1,048,576 characters once serialized. Anything longer is refused outright, and none of it reaches the recipient. Trying again with identical text gets the same refusal. No banner is printed in your terminal, so look in the tool result of the session that attempted the send. There the refusal states the message's size alongside the limit, under the wording `Message too large for cross-session delivery`.